A master's student browsing her run folder finds one answer marked as degenerate, yet she saw no reviewer start up and no second attempt at that question.

Both observations match how `/math-proof:siege`, in the math-proof plugin for Claude Code, works. It has no separate screening launch. The next round's plan judge screens the previous wave's answers itself and writes `DIR/judge/screen_r{r}.md`, where DIR is the run directory and r is the round whose workers produced the answers. In the check step of that next round, each verdict is appended to its query's line in `DIR/index.md`, provided those lines carry no screening verdict yet. The appended text is " | OK" or " | DEGENERATE: …". This is plain file handling, and nothing is re-run on a DEGENERATE verdict.